Origin, current size and root hash together describe an organization's Access Transparency log at one moment: which log it is, how large it is, and a Merkle hash committing to all of its entries, known as leaves. Anthropic writes these three values into a brief text document, signs it with one or more of the log's signing keys, and publishes it each time the log gets larger. In the beta transparency log served by the Compliance API, that document is the checkpoint.